**Q: I've shipped plenty of iOS apps but never touched Zoom's Meeting SDK. My impression is that it leans heavily on delegates and protocols. Is that fair, and what else stands out?**

That matches how the Zoom plugin describes it. The plugin is a partner-built Claude plugin in the anthropics/knowledge-work-plugins repository, and its iOS Reference Map lists "Protocol-heavy delegate architecture" as one of four notable API surface areas of the Zoom Meeting SDK for iOS. The other three, according to the map, are category extensions on `MobileRTCMeetingService`, helpers for audio, video, share and raw data, and what it calls "BO/webinar/AI companion interfaces". The categories matter for upgrades too: the same map flags category-level method movement between releases as something to watch.